A platform administrator named Hannah wants a trial run of new sign-off rules before she enforces them across her company's data pipeline repository. She assumes that a trial changes nothing, so the automatic Claude reviews that her engineers rely on should carry on.

Her trial run is observe mode in Claude Approvals, set with `mode: observe` in `.claude/approvals.yml`. In that mode the policy isn't enforced, and the **Claude Approvals** check on GitHub shows what it would decide. Approvals is in public beta for Team and Enterprise plans.

Her assumption about reviews is wrong, though. Automatic reviews from Code Review, a Claude Ship agent, normally stop on a pull request whose changed files are each under a directory with a policy file, and this holds in observe mode just as it does for enforced policies. To avoid the gap, Hannah should name the `claude/code_review` classifier in a rule for those files from the first day.